LinkedIn Hiring Pro, a Claude marketplace plugin for posting one free LinkedIn job, starts from details that the user shares or confirms. There are seven of them: job title, company, location, workplace type, employment type, responsibilities, and skills. Claude takes these details and drafts a clear job description from them.